**Q: I'm building internal admin tooling in Java. When did organization management and reporting features land in the Anthropic SDK?**

They arrived over several releases of the Anthropic Java SDK:

- 2.58.0 (2026-08-26) added support for Organization API endpoints.
- 2.60.0 (2026-09-01) added organization compliance settings in the Admin API, plus pagination on the organization rate limit list endpoints.
- 2.61.0 (2026-09-04) added Claude Tag category and user breakdowns to usage reports, and named types for the organization compliance settings state.

A tool that uses all of these needs 2.61.0 or later. The Organization API endpoints became generally available afterwards, in version 2.67.0 (2026-09-30).